**List Code Artifacts with curl**

The List Code Artifacts endpoint of Anthropic's Compliance API can be called from a shell with one curl command, made up of the endpoint URL and two headers:

```bash
curl https://api.anthropic.com/v1/compliance/apps/code/artifacts \
    -H 'anthropic-version: 2026-10-21' \
    -H "Authorization: Bearer $ANTHROPIC_COMPLIANCE_API_KEY"
```

One header sets the API version to `2026-10-21`. The other sends the Compliance API key, read from the `ANTHROPIC_COMPLIANCE_API_KEY` environment variable, as a bearer token. The reply is the first page of Artifacts owned by organizations under the parent organization, sorted by Artifact identifier.